Choosing which part of the Model Context Protocol (MCP) to implement depends on what a developer wants to achieve. If the aim is to make a service available for other developers to use, the component to write is an MCP server. When the aim is to reach servers that others have already built, the component to write is an MCP client. According to Claude Academy's course "Building with the Claude API", a typical real-world project needs only one of the two.